In Linked billing, a beta feature of the Claude API, a customer links a Claude organization to a developer's app, and that organization then pays for the app's usage. The charges follow the linked organization's own rates. Anthropic's approval page on `auth.claude.com` tells the approving person this before any spend cap is set: the **How it works** screen states the arrangement, and the person clicks **Continue** to move on.